**As a reviewer, which kinds of pull requests should make me worry about Claude prompt caching? The original implementation tested fine.**

Watch the ones that touch prompt assembly, meaning the code that builds `tools`, `system` and `messages`. Caching failures on the Claude API are typically regressions, not bad first implementations. The cache works when it is written, and then a later change makes every request miss. Three typical examples are:

- a new dynamic field added to the system prompt
- a feature that rewrites conversation history
- a tool list that stopped being deterministic

Caching matches on the exact bytes of the prompt prefix, so any of these invalidates what follows the change. Requests keep succeeding with no error, and the problem can go unnoticed for months.